**Dropping invalid thinking from Python**

To have Claude Opus 5.6 requests succeed even when a returned thinking block fails the prefix check, for instance because the system prompt changed after the block was produced, a Python SDK caller asks the Claude API to drop such blocks. An opening turn holds no earlier thinking, so the list printed below is empty. The feature is in beta: the header goes in `betas`, the choice goes in `thinking` under `block_binding`, and the method is `client.beta.messages.create`.

```python
client = anthropic.Anthropic()

response = client.beta.messages.create(
    model="claude-opus-5-6",
    max_tokens=16000,
    thinking={
        "type": "adaptive",
        "block_binding": {"prefix_mismatch_behavior": "drop_block"},
    },
    messages=[{"role": "user", "content": "Is 391 a prime number?"}],
    betas=["thinking-binding-controls-2026-08-01"],
)

print(response.input_transformations or [])
```